**Questions and Answers on the isolved People Cloud Connector for Claude**

*What is The Guardian?*

The Guardian is the part of the isolved People Cloud offering that its Claude marketplace listing describes for payroll teams. The listing says it analyzes every payroll run in real time.

*When does it report problems?*

Potential errors are flagged before the run closes, according to the listing.

*Does The Guardian correct a payroll run by itself?*

It does not. It prepares fixes, and those fixes await an administrator's approval. The listing puts the rule in one sentence: "Nothing commits without sign-off."

*Can employees see where their pay is deposited?*

Employees can review their direct deposit splits through the connector. A split is the way a paycheck is divided among accounts.

*Do full account numbers appear in that review?*

The listing states that account numbers are always masked when direct deposit splits are shown.

*Which tools does the listing name?*

Four tools appear on it: `get_time_off_requests`, `get_time_off_summary`, `cancel_time_off_request` and `submit_time_off_request`. Two of the names begin with `get`, one with `submit` and one with `cancel`, and each refers to time off.

*Is any listed tool named for The Guardian or for direct deposit?*

None of the four names mentions payroll runs or deposits. The Guardian and the direct deposit review appear in the listing's description of the connector, while its tool list holds only the four time off names.